**A proxy closes the connection before Claude's answer begins**

An application streams Claude API responses through a proxy, and the connection is closed for taking too long while Claude is still reasoning. The same thing can happen with no proxy when the client itself gives up. What needs adjusting is the timeout on that client or proxy. Raise its value, or have the timer reset on every stream event so that each event counts as activity.